**Context management on Claude via Google Cloud, Anthropic managed. Beta vs. not?**

Claude Models on Google Cloud (Anthropic managed) splits it like this:

| No beta label | Beta |
|---|---|
| Prompt caching | Context editing |
| Token counting | On-demand compaction |
| | Threshold compaction |
| | Message threads |
| | Resumable Messages |

Prompt caching includes the 5-minute duration, which is the default, the 1-hour duration, automatic caching, explicit cache breakpoints and cache diagnostics, and none of these five is marked beta. If you want to stay off beta features, caching and token counting are what you can use from this group. Both forms of compaction, context editing, message threads and Resumable Messages mean adopting a beta.